Four things are expected at the end of an Anthropic Cookbook notebook: a link back to its learning objectives, a summary of what was accomplished, suggestions for applying the lessons in the user's own context, and pointers to next steps or related resources. The body leading up to that ending should move in a logical order under headers, teach by demonstration, explain code before showing it and say afterwards what was learned. Both sets of expectations come from the checklist of the cookbook-audit skill in anthropics/claude-cookbooks.